**Worked example: testing a local stdio server with `mcpdo`**

A developer has built a Model Context Protocol (MCP) server into `build/index.js`, with a tool called `echo`, and wants to call it repeatedly with `mcpdo`, the experimental connection client in `@modelcontextprotocol/inspector`.

No catalog entry exists for the server yet, and none is needed. Besides catalog names (optionally read from a read-only file with `--config ./mcp.json`), `mcpdo connect` takes ad-hoc targets: an HTTP/SSE URL or a stdio command. From the project folder she could run `mcpdo connect node build/index.js`. The relative path works because a stdio server inherits the working directory and command resolution of the shell that ran `connect`, not those of the `mcpdod` background daemon that holds the connection.

That connection would be called `node`, since an ad-hoc connection is named after its first token. She prefers a clearer name and sets it at connect time:

```bash
mcpdo connect @dev node build/index.js
```

Next she calls the tool. Each call uses a single argument style:

```bash
mcpdo @dev tools/call echo message:=hi
mcpdo @dev tools/call echo --tool-arg message=hi
mcpdo @dev tools/call echo '{"message":"hi"}'
```

The fourth style is `--tool-args-json`. It and the inline JSON object are passed along verbatim, while the first two styles are typed by the tool's input schema. Styles cannot be combined within one call.

Once the tool behaves correctly, she can use `mcpdo tools/call --load` to load-test it over the same open connection.